Fixing gaps in the limit is a guardrail for non-promptable Claude offerings, which need working limits that the product enforces. It comes with a fallback rule: if you can't fix a gap promptly, treat the offering as promptable. The offering then has to meet what a promptable offering requires, which Anthropic lists under "Requirements for promptable and non-promptable offerings."